**Q: I'm new to this plugin. My restock list covers two suppliers, and I'm assuming I have to accept or reject the whole thing at once. Is that how it works?**

That assumption is mistaken. In Anthropic's Small Business plugin, the inventory-planner skill tells Claude to ask for purchase order approval vendor by vendor, not for the buy list as a whole. The skill illustrates this with two suppliers, Ferguson and Watsco: an owner may want the Ferguson order placed today and the Watsco order next week. Its reasoning is that forcing an all-or-nothing yes gets a no. With your two suppliers, you can approve one purchase order now and leave the other for later.